**Q: Someone on my team says routines, Workflows or fast mode got switched for Claude Code last week, and nobody remembers which. What should I search for in the API?**

Query the Compliance API with `GET /v1/compliance/activities` and inspect the `ClaudeOrganizationSettingsUpdated` activities. Each one has an `updates` array of changed settings, and these three Claude Code settings have their own `type` values:

- Routines: `"claude_code_routines_enabled"`
- Workflows: `"claude_code_workflows_enabled"`
- Fast mode: `"claude_code_fast_mode_enabled"`

All three carry `previous_value` and `current_value`, each an optional boolean or null. An entry with `"claude_code_workflows_enabled"`, a `previous_value` of `true` and a `current_value` of `false` shows Workflows going from on to off. Keep paging until `has_more` is `false`, since a page can hold fewer than `limit` activities.